`completed` is the claude.ai Security posture attestation value by which a person states that a control is in place. It does not always produce a pass in the Compliance API. For an automatic control, whose current value is checked against the recommended value, the Security posture endpoint response gives `failed` when the control is attested as Completed while that check fails. This is an exception to the general rule that a Completed attestation in effect yields `passed`.